A newly hired regulatory counsel at a mid-sized manufacturer has to decide which agency websites to monitor and does not want to track down every feed address by hand. Anthropic's claude-for-legal GitHub repository has a starting list for this: the Regulatory Source Catalog (`source-catalog.md`), a reference file for the reg-feed-watcher skill in the regulatory-legal plugin. The catalog supplies the options, while the choice of which sources to watch is made in the plugin's cold-start interview, which she runs first:

```
/regulatory-legal:cold-start-interview
```

That interview asks which regulators she watches and builds a watchlist. The catalog's URLs were verified as of May 2026. It cautions that feed URLs change, so if a source stops returning results, she should verify its address before assuming the regulator has gone quiet.